# Design note: overlapping allowed domains and federated connections in Claude Tag

Claude Tag has two kinds of configuration that can permit a request to the same host. A federated connection allows the requests it covers and supplies a credential for them. An allowed domain entry also allows requests, but it attaches no credential. When both cover a host, even through a wildcard or a `*` entry, Agent Proxy (which handles Claude's outgoing requests) uses one of them. If it uses the entry, the gateway or API sees no token, or AWS or Google Cloud refuses the call for having no valid credentials. Only some kinds of request may be affected, for example `GET` but not `POST`.

**When the domain entry wins.** A scope is the level at which a setting applies, such as a channel or a workspace. For the requests it allows, the entry is used instead of the connection in either of two cases:

- Its scope is narrower, as with a channel entry and a workspace connection.
- The scopes are equal and the entry was added earlier.

Connections are applied through bundles, and a bundle that reaches a channel through a channel rule counts as applied at the channel.

**Simplest design: no overlap.** Remove the entry, or edit it so that it stops covering the connection's hosts. The connection needs no domain entry for the requests it covers.

**When the entry has to stay.** An entry such as `*` also serves other hosts. Apply the connection's bundle at the entry's scope or a narrower one, then remove the entry and add it back with the same settings, which leaves the connection as the older of the two.